Some rows in a theater chain's "who touched what" spreadsheet have an empty email column, and the developer who exports security sign-off changes from Claude Platform suspects a bug.

The rows come from `org_security_control_attestation_updated` activities in the Compliance API's Activity Feed, which track attestations on the Security posture page. A change made by a person has a `user_actor`, and its `created_at` is the time of that change:

```json
"actor": {
  "type": "user_actor",
  "email_address": "priya@example.com",
  "user_id": "user_01WxYzAbCdEfGhJkMnPqRsTu",
  "ip_address": "192.0.2.34",
  "user_agent": "Mozilla/5.0..."
}
```

An automatic change, such as `action` `lapsed`, has a `system_actor` instead, because no person made it. Its `created_at` is the time at which the change was recorded, which can be later than the change itself. The export should branch on the actor's `type`, label those rows as automatic, and caption their timestamp as the recorded time.